**Q: Our CI pipeline can't type slash commands. Is there a way to run Claude Code's `/ultrareview` from a script?**

Yes. Claude Code 2.1.120, released April 28, 2026, added a subcommand for this: `claude ultrareview [target]`. It runs `/ultrareview` non-interactively, so it works from CI jobs and scripts. The target argument is optional.

```
claude ultrareview
claude ultrareview --json
```

The findings are printed to stdout, and adding `--json` gives you the raw output instead. The exit code reports how the run ended: 0 on completion and 1 on failure. To see what the review found, read stdout. Run `claude --version` on the CI machine to confirm it has 2.1.120 or later.